Workspace credits are consumed when a test is run with AI participants. This condition applies in Perspective AI, a service for AI-moderated customer interviews, and it is disclosed on the connector's Claude marketplace listing alongside the changes Claude can make, such as creating participant invite links and overwriting a study's settings.